A team running a Claude-powered travel booking agent notices that overwritten files in its customer's bucket vanish after a few days while current files stay. They want to know what the bucket cleans up by itself.

On Claude Platform, the Terraform setup file for an Enterprise Frontier Safeguards (EFS) customer-held Amazon S3 bucket defines these lifecycle rules:

| Scope | What expires |
|---|---|
| `slab/`, `media/`, `safeguards-data/slab/`, `safeguards-data/media/` | Only noncurrent versions, after 3 days |
| `inventory/`, `safeguards-data/inventory/` | Reports after 14 days, noncurrent versions after 3 days |
| Whole bucket | Incomplete multipart uploads, aborted after 7 days |
| Whole bucket | Expired delete markers, removed |

A noncurrent version is an earlier copy left when a file is replaced or deleted. The four retained-data prefixes have no expiry rule for current versions, which explains what the team saw. The 14-day expiry applies to S3 Inventory reports alone.